**Q: How does the Anthropic Terraform provider classify a personal key that's scoped to the organization instead of a workspace?**

That depends on whether the provider block sets `workspace_id`, and the same logic applies to organization-scoped service account keys.

With no `workspace_id`, the provider treats the key as an organization-level credential.

With `workspace_id` set, the key acts in the workspace the argument names. This is the exception to the usual rule, under which `workspace_id` only checks the workspace that a credential already acts in. If the key can't use the named workspace, the provider stops with an error. Setting the argument doesn't confine you to workspace-level work either: the key can also manage the organization resources that accept it.